"Set up a changelog" is enough of a request to put Claude to work on a Mintlify site. So are "Use the mint CLI to get recent user comments and identify any pages to update." and "Update the quickstart guide based on this user feedback". Each is an example prompt for the Mintlify plugin, whose skill turns on automatically when Claude is asked about any Mintlify task.